**Q: I've sat through plenty of AI trainings that were all theory. Does AI Fluency for Small Businesses on Claude Academy tie its framework to any real work, or does it stay abstract?**

It ties the framework to real work. AI Fluency for Small Businesses takes the 4D Framework and its loops and applies them in three areas: research, business data and everyday workflows. Those applications are also part of what you are tested on, since the course's 7-question final quiz revisits both the framework itself and how the course uses it in those three areas. The course includes guidance on AI use policies as well.